Sofia, a product manager, installed the design plugin from Anthropic's knowledge-work-plugins repository and went looking for a ready-made link to her usage data in Mixpanel. She found included servers for chat, design tools and project trackers, but nothing for usage metrics, and asked whether something was missing from her setup.

That gap matches how the plugin is defined. Product analytics, written `~~product analytics` in plugin files, is the only one of its six connector categories with no included MCP server, the connector that links the plugin to an outside tool. Amplitude, Mixpanel, Heap and FullStory are listed as options. The placeholder stands for whatever analytics tool the user connects, and any MCP server in the category works, so Sofia needs to connect an MCP server for Mixpanel herself.